`skipWebFetchPreflight` arrived for third-party (3P) deployments in Claude Desktop v1.37937.0 (2026-08-25) and was off by default. With the setting enabled, Code sessions no longer contact api.anthropic.com before they fetch a web page. Removing that preliminary request fixes page fetches that fail on networks where api.anthropic.com is blocked.